**If the hillclimb loop thinks deleting part of my Claude app's prompt would score higher on the eval, can I stop it from touching that part?**

Yes. Put it on the off-limits list. Before the first round, `/claude-api hillclimb` asks which parts of the prompt or code must be left alone even when changing them looks helpful. That list is a hard constraint, so a listed item is not edited, whatever gain an edit might promise.

Fill in the list even if you set the scope to "whatever moves the target." A wide scope is fine, but there is almost always something to protect. Typical entries are a compliance disclaimer, a tone requirement, or a tool that is contractually required.